**`"between_tools"` rules out `drop_block`**

`"between_tools"` is what Claude Sonnet 5.5 offers as a thinking type in place of `"disabled"`. It does not accept `block_binding`, and a request carrying both is rejected with a 400. As a result `drop_block`, the mode that discards thinking blocks invalidated by a history edit, is unavailable while this type is active. Some visibility remains: on a request that gets no error, sending the preserved-thinking beta header by itself lists the blocks that failed the check as `thinking_mismatch_allowed`.